**Q: I'm new to this. Once Claude has finished my proposal with the grant-rfp-writer skill, what is supposed to happen before it goes in?**

An approval step comes first. The grant-rfp-writer skill, part of Anthropic's small-business plugin, tells Claude to state exactly what is being sent, to whom, by when, and what it commits your organization to. That last item includes the reporting burden that follows if you win. Claude is then instructed to wait for a yes and to submit only after getting one. The skill also addresses timing: the submission should go in early enough that deadline-day traffic on the submission portal is not a risk. The skill requires this because a submission is binding and cannot be edited after the portal closes.